During tax season, an accounting practice keeps a second copy of its depreciation plugin just for testing, so that half-finished builds never reach the accountants. Keeping both copies aligned is tedious.

Pinning in the Claude Enterprise Plugins API separates uploading from serving on a single organization-owned plugin. The developer sends `POST /v1/organizations/plugins/{plugin_id}` with `served_version_id` set to the current good version, which makes `served_version_pinned` `true`. Afterward, a version from the API or from a Git synchronization is stored and advances `latest_version_id`, but members are not served it until someone chooses it.

The pipeline can then upload each build with `POST /v1/organizations/plugins/{plugin_id}/versions`, let the content scan run if the organization has scanning on, test the build, and promote it with the same call that set the pin. The cost is that a pin cannot be undone: the plugin can only be pinned again.